scArches stands for single-cell architecture surgery. The scArches reference in the scvi-tools skill of Anthropic's bio-research plugin lists four things that it enables: mapping new data to existing reference atlases, extending models with new batches or studies, transfer learning without full retraining, and preserving the structure of the reference while the new data, called the query, is integrated.